**New admin here. If guests can chat with Claude in Slack, can they also click approve on its permission prompts or shut a session down?**

Chatting, yes; controlling, no. When Claude Tag's **How should Claude work in channels with guests** setting is **Channel only**, a Slack guest reaches Claude in two ways: by mentioning `@Claude`, or by replying in a thread Claude is part of. Claude answers them either way.

Approvals and session controls are off limits to guests. A guest can't approve a tool or permission request, and clicking approve grants nothing. Restarting, muting, forking, and stopping the session are also unavailable to them. These rules describe the **New** Claude Tag version; scopes on **Legacy (disabled)** treat a guest channel as **Restrict**.